Real values can leave Claude Code's self-hosted Agent Proxy unredacted if a rollback goes too far into the past, because a proxy version older than the configuration can disregard it. The configuration at stake is the redact setting. When one is turned on, any version that predates the moment it was set is not a safe rollback target and must not be restored.